# The primary thread and session threads in Claude Managed Agents

Claude Managed Agents lets several agents cooperate inside one multiagent session. Every agent gets a separate session thread to work in, and workflow runs create session threads as well. The feature is in beta under the header `managed-agents-2026-04-01`, and the beta is offered on the Claude API, Amazon Bedrock, Claude Platform on AWS, and Claude Models on Google Cloud (Anthropic managed).

Activity can be observed at two levels. The session-level event stream, `/v1/sessions/{session_id}/events/stream`, is treated as the primary thread. It condenses what happens across all threads. For a subagent, it shows when the work begins, when it ends, and any blocking event, such as a request for tool permission. It leaves out the rest of the subagent's activity. To study what one particular agent did, you examine that agent's session thread.

The session's `status` field (`Status` in C# and Go) is a summary of the same kind, since it aggregates the activity of all agents:

- One `running` thread is enough to make the whole session `running`.
- A workflow run in progress can hold the session at `running`, even at a moment when none of its threads is doing work.
- The session is `idle` when no thread is working and a thread is waiting on your client.

Suppose three subagents have been started and two have stopped while the third is still `running`. The session reports `running`, and that value doesn't say which agent is busy. The primary stream shows the start and end of each subagent's work, and the third agent's session thread holds the detail of what it is doing.